The invoice-chase skill, part of Anthropic's Small Business plugin in the GitHub repository anthropics/knowledge-work-plugins, drafts payment reminders for customers with overdue invoices. Before drafting any of them, it tells Claude to read the plugin's shared voice profile, which governs how a message sounds. The skill's stated reason is short: "Reminders go out under the owner's name."